One hour is how long an app can use a Zoom access token before it expires, whichever OAuth flow issued it. A backend using Server-to-Server (S2S) OAuth, a SaaS app using User OAuth, a TV or kiosk app using Device Flow, and a bot using the Chatbot flow all receive tokens with that lifetime. The number is listed for each flow in the Zoom plugin's OAuth flows guide, found in Anthropic's knowledge-work-plugins repository.